# Timeline: how hooks grew in Claude Code, versions 2.0.37 to 2.0.54

Claude Code is Anthropic's agentic coding tool for the terminal and IDE. Its hooks attach custom handling to named events, such as a tool call, a notification or a subagent starting or stopping. Six releases in the 2.0 series extended them.

**2.0.37.** Notification hook events gained matcher values. The same release gave output styles a new frontmatter option, `keep-coding-instructions`.

**2.0.41.** Prompt-based stop hooks gained a `model` parameter, so a user could name a custom model for hook evaluation. The SDK began to support custom timeouts for hooks. Outside hooks, plugins gained support for sharing and installing output styles, and teleporting a session from web started setting the upstream branch automatically.

**2.0.42.** Two fields were added to `SubagentStop` hooks: `agent_id` and `agent_transcript_path`.

**2.0.43.** The `SubagentStart` hook event arrived one release after those `SubagentStop` fields. The `PreToolUseHookInput` and `PostToolUseHookInput` types each gained a `tool_use_id` field. Agent definitions changed too: custom agents received a `permissionMode` field, and a skills frontmatter field made it possible to declare skills that auto-load for subagents.

**2.0.45.** A new hook, `PermissionRequest`, could approve or deny tool permission requests automatically, using custom logic.

**2.0.54.** `PermissionRequest` hooks were enabled to process "always allow" suggestions and to apply permission updates, which extended them beyond the approve-or-deny decision introduced in 2.0.45.